To get a service ready on the SPIRE side for calling the Claude API through Workload Identity Federation, ask three questions, assuming SPIRE's OIDC Discovery Provider is up. Do issued tokens name the discovery URL as their issuer? That is set by `jwt_issuer`. Can the service fetch a JWT-SVID, the signed token form of its identity, with Anthropic's audience? And does SPIRE have a record for the service? That last item is its registration entry.